**I've written `WeatherService` for the Spring AI MCP weather server. What's the main class that starts it?**

The entry point of the Spring AI Java Model Context Protocol (MCP) weather server is a Spring Boot application class named `McpServerApplication`, annotated with `@SpringBootApplication`:

```java
@SpringBootApplication
public class McpServerApplication {

    public static void main(String[] args) {
        SpringApplication.run(McpServerApplication.class, args);
    }

    @Bean
    public ToolCallbackProvider weatherTools(WeatherService weatherService) {
        return MethodToolCallbackProvider.builder().toolObjects(weatherService).build();
    }
}
```

Its `main` method calls `SpringApplication.run`, and the `weatherTools` bean uses `MethodToolCallbackProvider` to turn the `@Tool` methods of `WeatherService` into callbacks for the MCP server. Build the server with `./mvnw clean install`.